Engineers who defend a regional utility's network are building an assistant to help triage intrusion alerts. They prototyped on Claude Fable 5, have heard that Anthropic offers a model for defenders, and want to know whether they can simply switch and what it would cost.

The model is Claude Mythos 5, offered separately for defensive cybersecurity workflows. Access is restricted: it is available only to organizations verified through Anthropic's verification programs, such as the Cyber Verification Program, so verification comes first. Claude Mythos 5 shares Claude Fable 5's specifications and pricing. The team's capacity and cost estimates therefore carry over: a 1M-token context window, 128K tokens of maximum output, $10 per million input tokens and $50 per million output tokens. Without verification, the organization cannot use Claude Mythos 5.